**Sending a chosen option back to Claude**

Ravi teaches a web course and wraps Claude Code in a simple picker for students. A student has clicked "React", and Ravi needs the exact shape that hands the choice back.

The question came from `AskUserQuestion`, Claude Code's multiple-choice tool. A `PreToolUse` hook, which runs before the tool does, answers it by returning `"allow"` with `updatedInput`. That object holds the original questions plus an `answers` object mapping each question's text to the chosen answer. The questions must be included because `updatedInput` replaces the entire input object.

```json
{
  "hookSpecificOutput": {
    "hookEventName": "PreToolUse",
    "permissionDecision": "allow",
    "updatedInput": {
      "questions": [
        {
          "question": "Which framework?",
          "header": "Framework",
          "options": [{"label": "React", "description": "Component library"}, {"label": "Vue", "description": "Progressive framework"}],
          "multiSelect": false
        }
      ],
      "answers": {"Which framework?": "React"}
    }
  }
}
```

The tool then runs without prompting.